The `anthropic-version` header is an optional string on the Claude API's Delete Workspace Member endpoint, the beta organization operation that removes a user from a workspace. Anthropic's curl example for this endpoint includes the header and gives it the value `2026-10-21`, written on the command line like this:

```bash
-H 'anthropic-version: 2026-10-21'
```